A shopping assistant streams Claude's replies into a chat window while Claude works on store websites. To seem faster, the developer planned a parser for half-finished JSON and intended to start clicking as soon as the first instruction appeared.

Neither plan suits the browser use tool (`browser_toolset_20260801`) on the Claude API. When a response is streamed, the `input` of each member call, meaning each individual browser operation such as `left_click` or `type`, comes as a single complete `input_json_delta`. It is not split into fragments.

The application should wait for the assistant turn to finish before running the batch, the set of member calls in that turn. After the turn ends, it runs the `tool_use` blocks sequentially in the order they appear and returns one `tool_result` for each in a new `user` message.